**Q: We were about to stand up a cron server just to trigger a weekly agent report. Does Claude Managed Agents have anything native for recurring work?**

It does, and the feature is called scheduled deployments. With scheduled deployments, Claude Managed Agents supports recurring agent runs on a cron schedule, which matches a repeating job like your weekly report.

Scheduled execution is one of the workloads the product is best for. Others include long-running tasks with multiple tool calls, stateful sessions and cases where you want minimal infrastructure, with no agent loop, sandbox or tool execution layer to build. Claude Managed Agents is Anthropic's pre-built, configurable agent harness. It is in beta, and its beta header value is `managed-agents-2026-04-01`.